Measuring what an AI agent costs on long-horizon software engineering work calls for a coding benchmark, and a public one carries the risk that models saw its tasks in training. Anthropic addressed that risk with a recall check, in which a model judge found strong signs of recall on some of the problems. The benchmark checked this way, and used in Anthropic's measurements of cost and intelligence on Claude Platform, is Scale AI's SWE-bench Pro, published in 2025.